Keeping a shortened history valid without server-side edits is possible on Claude models that compare the conversation as sent, but the options are narrow. The application can send one summary message and nothing from before it. Alternatively, it can collapse old tool results and discard each thinking block that comes afterwards, accepting that the reasoning in them is gone. These are the client-side compaction and prune forms that survive the preserved-thinking check.